# Questions and answers: how far the prompt-audit numbers for Claude can be trusted

**What did Anthropic test?** In early August 2026 it ran 44 support tickets with deterministic grading under six system prompts. Each prompt was the same clean prompt plus one pattern that is common in prompts written for Claude Opus 4.8 and Claude Sonnet 4.6. A prompt audit checks such a prompt against the model that now runs it and removes the leftover pattern. Three cases were compared: the older model, the newer model on the same prompt, and the newer model after the audit.

**What happened when the prompt stayed untouched?** The bill rose. Claude Opus 5 spent 36% more per ticket than Claude Opus 4.8 did on the prompts written for Claude Opus 4.8, and accuracy did not move.

**How much did the audit recover?** On Claude Opus 5, the audited prompts were 14% cheaper per ticket than the unaudited ones. That figure comes from unrounded means; the rounded costs of 3.43 and 2.93 US cents per ticket work out to 14.6%. The share of tickets resolved correctly went from 92% to 97%.

**Is a five-point gain on 44 tickets real?** The 95% confidence interval for the Claude Opus 5 gain runs from 3 to 8 points, so it excludes zero, though the exact size is uncertain.

**Does the same accuracy gain apply to Sonnet?** No gain was shown there. For the move from Claude Sonnet 4.6 to Claude Sonnet 5, the audit also lowered the cost per ticket by 14%, but accuracy stayed level and the differences observed were within noise. The Sonnet result supports a cost claim only.